A finance systems developer wants to put each department's Claude activity next to its spending cap, and he has started building a lookup table to match the two data sets. He doesn't need one. The Claude API's List User Activity endpoint (Claude Enterprise, `read:analytics` API key) returns `rbac_group_id`, the tagged RBAC group identifier in the form `rbac_group_...`, spelled the same way as in the spend-limits API. The two data sets can be joined on it directly.

The field is present only when the request grouped by `rbac_group_id`, so ordinary per-member rows lack it:

```bash
curl -g "https://api.anthropic.com/v1/organizations/analytics/users?date=2026-04-14&group_by[]=rbac_group_id" \
    -H 'anthropic-version: 2026-10-21' \
    -H "Authorization: Bearer $ANTHROPIC_API_KEY"
```

That grouping, the only one the endpoint supports, aggregates members per group.